`"invalid_request_error"` is the error type that marks a validation failure in an `"errored"` result from the Claude API's Message Batches API. Such a request must be fixed before it is retried. Any other type is a server error, which is safe to retry. The Anthropic Python SDK nests the API error at `result.result.error.error`, with `error` written twice. `message_batch` is the object returned at batch creation.

```python
import anthropic

client = anthropic.Anthropic()

for result in client.messages.batches.results(message_batch.id):
    if result.result.type == "errored":
        api_error = result.result.error.error
        if api_error.type == "invalid_request_error":
            print(f"[{result.custom_id}] Validation error - fix request and retry")
        else:
            print(f"[{result.custom_id}] Server error - safe to retry")
```